A fourth-grade teacher has one fraction lesson and three groups of students. She wants to know where each group should start: with objects in hand, with a drawing, or with symbols.

Anthropic's `k12-lesson-differentiation` skill, included with Claude for Teachers, answers this in its math reference with a CRA entry point for each tier. CRA stands for Concrete, Representational, Abstract. The Below tier begins at Concrete, a manipulative or physical model, and moves to Representational, a diagram or visual model. The At tier begins at Representational and moves to Abstract, meaning symbolic or numeric work. The Above tier begins at Abstract and moves to Connection: a generalization, a structural insight or a forward standard.

The entry points sit under rule R3, which says below-level scaffolds route students up to grade-level work from a named prerequisite and are not "just easier."